`AsyncAnthropicBedrock(` and `AnthropicBedrock(` are the search strings for Bedrock client constructors in a project that uses the `anthropic` Python SDK. When upgrading from 0.x to 1.x, each constructor call needs review, because it may rely on the old region fallback from 0.x.

```
rg -n -F "AnthropicBedrock("
```

As a literal substring search, this one command matches both class names.